A wine merchant's sourcing assistant sometimes gives up with a "tool input cut off" error. The logs show `stop_reason: "pause_turn"` on those turns. The developer's safety check throws whenever a turn contains a tool call and did not end in `tool_use`.

That check is one value too strict. In the Claude TypeScript SDK's streaming beta tool runner (`client.beta.messages.toolRunner` with `stream: true`), a turn that carries a tool call may continue on either `tool_use` or `pause_turn`:

```typescript
const message = await messageStream.finalMessage();
const hasToolUse = message.content.some((b) => b.type === "tool_use");
const mayContinue =
  message.stop_reason === "tool_use" || message.stop_reason === "pause_turn";
if (hasToolUse && !mayContinue) throw new Error(`stopped: ${message.stop_reason}`);
```

From `@anthropic-ai/sdk` 0.121.0 the runner resumes `pause_turn` itself, so on those versions letting the value through is enough. Any other ending on a turn with a tool call still halts the loop, and `refusal` or `schema_enforcement_failed` should halt it on any turn.